**Q: My Zoom API calls keep failing with "Invalid access token". Does the Zoom plugin for Claude have anything on this?**

A: It does. The partner-built Zoom plugin in Anthropic's knowledge-work-plugins GitHub repository has a troubleshooting file called the "Token + Scope Playbook (Invalid Access Token / Missing Scopes)". It belongs to the plugin's rest-api skill, at `partner-built/zoom-plugin/skills/rest-api/troubleshooting/token-scope-playbook.md`.

The playbook says it covers the most common REST API forum failures, and it names these:

- `401` / `403` responses
- `"Invalid access token"`
- `"does not contain scopes"`
- `"Access token is expired"`

Your error is the second item on that list, so this playbook is the right file to work through.